**We want one deploy skill versioned separately and used in three repos. Best approach in Claude Code? Also worried about name clashes.**

Package it as a plugin. In Claude Code a plugin is a versioned bundle of skills, hooks, and commands. The root `.claude/skills/` directory suits skills shared inside a single repository, but a plugin is the right choice once shared skills need a version history of their own or have to work across repositories.

Name clashes are handled for you. Skills that come from a plugin are namespaced in the form `plugin-name:skill-name`, so they never collide with the skills defined in individual directories. Maintenance is also simpler, since a platform team can version and update the skills in a single place.